**Free wins versus tradeoffs when lowering Claude costs**

"Free wins" is the Claude Platform label for levers that reduce spend while output quality stays the same. Four belong to this group: prompt caching, token hygiene (trimming unneeded tokens), a prompt audit against the model currently in use, and batch processing. "Tradeoffs" is the label for levers that exchange cost for intelligence: model choice, effort, output caps and session budgets, an elapsed-time clock, and multimodel architectures. Behind both groups, a workspace spend limit serves as the backstop.